A developer who wants an answer with no up-front thinking from Claude Opus 5, Claude Sonnet 5.5 or Claude Haiku 5.5 has to keep effort at `high` or lower. Going above that ceiling while thinking is off makes the Claude API return a 400 `invalid_request_error`. The two levels that trigger the rejection are `xhigh` and `max`, and the parameter that carries them is `output_config.effort`.